The screen can stay empty for longer with a Claude model that wins on the first-token measurement. This happens when the model thinks before producing its first output, which pushes back the point at which anything is visible. When comparing models on the Claude API, the two numbers to keep apart are time to first token (TTFT) and time to first visible output.